**Claude Fable 5.2, Mythos 5.2 and the 5.6 models: no record-only mode**

Claude Fable 5.2, Claude Mythos 5.2 and the 5.6 models enforce the preserved-thinking check for every account. That check requires each replayed `thinking` block to match the `system` prompt, `tools` and earlier messages that produced it. These models have no record-only mode, and the default result of an enforced mismatch is a 400 error. On Claude Mythos 5.1 the check is enforced by default.